**Writing the spend limit test correctly in Rust**

To learn whether a Claude API request failed because an enforced spend limit was reached, a Rust program puts an `Option` holding a reference on the right-hand side of the comparison, not a bare enum value. The method on the left is `error_code()`, available on API errors in the `anthropic` crate (beta). Used as a match guard, it looks like this:

```rust
Err(CallError::Api(error))
    if error.error_code() == Some(&anthropic::error::ErrorCode::EnforcedSpendLimitReached) =>
{
    eprintln!("Spend limit reached: {error}");
}
```